**Where to get a key for calling the Claude API**

Anyone who wants to make requests to the Claude API needs a valid API key, so the practical question is where to obtain one. The answer is a Claude Console account: log in, then create the key. When checking API connectivity, this login and key creation come first, followed by a test request and a check of its result.